An internal help-desk assistant needs Claude to use two MCP servers, one for documents and one for search, each at its own address. Its developer wants to know how one installation exposes both, and which hostnames Claude will use.

In the Anthropic Helm chart for MCP tunnels on Claude Platform (research preview), `gateway.config.routes` in `values.yaml` holds one entry per upstream MCP server. Each entry maps a name to an address reachable from the Kubernetes cluster:

```yaml
gateway:
  config:
    routes:
      docs: http://docs-mcp.internal:8080
      search: http://search-mcp.internal:8080
```

The name goes in front of the tunnel's domain. With these routes, Claude reaches the servers at `docs.<your-tunnel-domain>` and `search.<your-tunnel-domain>`. Both servers must be running and reachable from the cluster on the configured addresses.